# Claude Mythos Preview and Claude Sonnet 5.5: two thinking exceptions compared

Both Claude Mythos Preview and Claude Sonnet 5.5 return a 400 error for `thinking: {"type": "disabled"}`, and each accepts a thinking value that sets it apart. The similarity ends there.

**Claude Mythos Preview** keeps thinking always on. When the request has no `thinking` field, it runs in adaptive mode. Unlike every other always-on model, it also takes extended thinking, written as `"thinking.type.enabled"` with `budget_tokens`. It has no setting that switches thinking off.

**Claude Sonnet 5.5** can skip thinking before its response through a dedicated type:

```json
{"thinking": {"type": "between_tools"}}
```

No other model accepts this value, so sending it to Claude Mythos Preview yields a 400 starting `"thinking.type.between_tools" is not supported for this model.` In this mode Claude Sonnet 5.5 answers without thinking first, yet the short notes it produces between tool calls are delivered as thinking blocks. Code that parses its responses should still expect that block type.

**Effort limits.** `between_tools` must be sent at `high` effort or below. On models that restrict effort while thinking is off, whether through `"disabled"` or `"between_tools"`, two requests fail. Asking for `xhigh` or `max` returns an error such as:

```text
output_config.effort 'xhigh' is not supported when thinking is disabled on this model. Use effort 'high' or below, or enable thinking.
```

Switching levels partway through a conversation also returns a 400, and its `messages.N:` prefix identifies the message that made the switch. A conversation that keeps thinking off holds one level, `high` or lower, from start to finish.